Michael Moore, Anthropic's Cybersecurity Lead, pairs each project in "Seven security projects for defenders to start now" (December 18, 2026) with a metric. He advises security teams to measure where they stand on those metrics today, even if they won't like the numbers, and to share the results with leadership and the board. In his words, "Your own baseline is usually the most useful evidence in a budget request."